**Q: Is `SetParams()` the harmless option in C#? I figured only `PushMessages()` affects history, since that's the one dealing with messages.**

Both have the same side effect in the C# SDK's tool runner, which is in beta. Calling `SetParams()` or `PushMessages()` flags the runner's state as modified. For that turn, the runner then skips its automatic append of the assistant message and tool results, and it doesn't run the tool calls that Claude requested.

From that point the turn is yours. Execute the tool in your own code, then push the assistant message and a tool result with `PushMessages()`. Without those, the conversation makes no forward progress. Make these changes only when the stop reason is `tool_use`, and pass `maxIterations` when creating the runner to bound the loop.